Priya runs operations at a small logistics firm. She taught Claude her team's shipment-exception review while chatting, and now she wants the same steps when she hands off a longer task, and again when her developer colleague workflow moves into the terminal. So far she has pasted the same instructions into each place.

A Claude plugin removes the pasting. A plugin is a group of files that teaches Claude a specific job, and its skills are the knowledge and workflows inside it. Those skills are available in conversations, in tasks, and in Claude Code. Priya can select Customize > Plugins > Add > Create with Claude, describe the review, and select Save plugin when the file card appears. The same skills are then at hand in all three places. Plugins require a paid plan: Pro, Max, Ultra, Team, or Enterprise.